Environments in the Claude API (beta) are either Anthropic Cloud or self-hosted, and the choice decides which settings a request can include. A network policy and a package list can be given only for the Anthropic Cloud kind, through its optional `networking` and `packages` fields. The self-hosted kind accepts nothing except its type marker. The choice is written as `"type": "cloud"` or `"type": "self_hosted"` inside the `config` object sent to `POST /v1/environments`.

```json
{
  "name": "python-tools",
  "config": {
    "type": "cloud",
    "networking": {"type": "unrestricted"},
    "packages": {"pip": ["pandas"]}
  }
}
```